**RBAC Group member endpoints (Claude Platform Organization API)**

List RBAC Group Members, Add RBAC Group Member and Remove RBAC Group Member are the Claude Platform Organization API endpoints for the membership of an RBAC Group, a group of users in the Claude Enterprise tenant:

```
GET /v1/organizations/rbac_groups/{rbac_group_id}/members
POST /v1/organizations/rbac_groups/{rbac_group_id}/members
DELETE /v1/organizations/rbac_groups/{rbac_group_id}/members/{user_id}
```

They list the members, add a User and remove a User, in that order. Membership of groups provisioned by an identity provider (source type `"scim"`) cannot be modified via the API.